Mapping out businesses together with client workspaces, source accounts, properties and the reporting groups that are permitted is one task covered by the Business Context Skills - Automations.app plugin. The Claude marketplace listing calls the result a "safe mapping," and the skill that builds it is named business-context-account-mapping.